**Two routes from Claude Code to a collector**

An organization running the Claude apps gateway can get Claude Code CLI telemetry to its collector in two ways. In the direct route, a policy names the collector and sessions export to it without any relay. In the relayed route, the CLI delivers its metrics, its logs and any enabled traces to the gateway as OTLP (OpenTelemetry Protocol) over HTTP, and the gateway passes them along unchanged to every destination configured for them. The relayed route is set up in the `telemetry` section of `gateway.yaml`.